**New to Managed Agents here. My session exists, but how do I tell the agent what to do from TypeScript?**

Input reaches a Claude Managed Agents session as events. To send a chat-style instruction, call `client.beta.sessions.events.send` with the session ID and an `events` array that holds a `user.message` event. Its `content` is an array of blocks, and a text block carries your words:

```typescript
await client.beta.sessions.events.send(session.id, {
  events: [
    {
      type: "user.message",
      content: [{ type: "text", text: "Review the auth module" }],
    },
  ],
});
```

The `session` object is what `client.beta.sessions.create` returned. To read the reply, open the event stream with `client.beta.sessions.events.stream(session.id)` before you send, because that stream carries only events that happen after it opens. The agent's text arrives in `agent.message` events.